**I figured the Flipsnack connector for Claude could only edit a collection's title and description. Is that all?**

No, it reaches further than that. Besides the title and description, the Flipsnack connector can update a flipbook collection's visibility and its display settings. The display settings named in the connector's Claude marketplace listing are the player look and feel, controls, background color, auto-flip and password. You could, for example, ask Claude to change a magazine's background color or its auto-flip setting. Updating a collection is marked as destructive, so the listing says Claude asks before it runs the update.